When information has to outlast a single Claude Managed Agents (beta) session and be available in later ones, the tool for the job is persistent cross-session memory. It is attached to a session as a resource, with a cap of 8 per session, separate from the limit of 999 on file resources. The resource is declared with `type: "memory_store"`.